An integration consultant wants to cut round trips. Her plan bundles eight lookups and a dozen updates into one call, then writes 500 customer records in another.

Both steps break Salesforce limits recorded in the salesforce-api skill reference of the salesforce plugin in anthropics/claude-tag-plugins. A Composite request, `POST /composite`, packs several API calls called subrequests into one. It allows at most 25 subrequests, of which at most 5 may be query or sObject-collections subrequests. Her twenty subrequests fit under 25, but if the eight lookups are queries, they must be spread over at least two requests. The body has this shape:

```
{allOrNone?, collateSubrequests?,
 compositeRequest:[{method, url, referenceId, body?, httpHeaders?}]}
```

Composite Collections, at `/composite/sobjects`, handle at most 200 records per call. The 500 records therefore need three calls, for example 200, 200 and 100.